**Promptable and non-promptable offerings on Claude Platform**

A promptable offering is a product or feature built on Claude Platform in which your own customers, called end customers, give Claude open-ended instructions and receive open-ended output. A non-promptable offering is the other class: it reliably limits the instructions that reach Claude, the output that comes back, or both. One dependable limit on either side is enough to place an offering in the non-promptable class.